**First time streaming from Claude. Does each piece that arrives hold the whole answer so far, or only the new words?**

Only the new words. Claude API version `2023-06-01` introduced a new format for streaming server-sent events (SSE), the mechanism that delivers a response in pieces, and in that format completions are incremental:

```
" Hello"
" my"
" name"
" is"
" Claude."
```

To build the full text, append each piece to what you already have. The format it replaced was cumulative, with every piece repeating everything generated up to that point:

```
" Hello"
" Hello my"
" Hello my name"
" Hello my name is"
" Hello my name is Claude."
```

Code written for that older format, which treats the latest piece as the complete text, would keep only the final fragment of an incremental stream.